**Comparison: what the fictional Miller prep document states and what it leaves open**

The Miller household is a fictional sample of `/pre-meeting` output in Anthropic's Claude for Financial Advisors plugin for Claude Cowork. Its agenda, talking points and draft action items fix some matters before the meeting and leave others undecided.

| Topic | Fixed in the prep document | Left open |
|---|---|---|
| Meeting flow | A numbered 45-minute agenda, each item timed | — |
| Performance | Trailed the blended benchmark by 0.3 points, due to the international underweight | — |
| Financial plan | 81% probability of success, retirement starting in 2030, as last run in May | — |
| Rebalancing | Discussed in the 15-minute item on the quarter and the equity drift | Decision to be confirmed in the meeting |
| Social Security at 62 | Listed as an expected question | Claiming age, to be modelled |

The agenda starts with the clients themselves, giving 10 minutes to how they feel, Casey's work news and the new grandchild. Quarterly results and the rebalancing question follow, then a Roth conversion (10 min), the open umbrella policy and 529 items (5 min), and next steps (5 min).

On results, the talking points have the advisor state the shortfall and its cause "first, and plainly", and date the plan figures to the planning platform's last run. Anticipated questions begin with "Expect:" and come with prepared responses.

One of them, "Should we take Social Security at 62?", gets no yes or no. The response calls claiming age worth modelling in the planning software, including how long either spouse expects to keep working.

The action items are four unticked boxes taken from the planning topics and open items: confirm the rebalance decision in the meeting, model a partial Roth conversion and send a summary, deliver the 529 comparison, and close the umbrella policy review with a quote decision.